Suppose a handler for structured outputs checks how each Claude response ended and has a branch that never fires on Claude Fable 5.2. One explanation is that the branch waits for a value this model does not produce. Among the response differences between later models and the 5.5-and-earlier group (Claude Mythos Preview included) is a missing `stop_reason` value: the earlier group doesn't return `schema_enforcement_failed`.